Kilo by Anaconda is an AI coding agent. Developers and engineering teams use it to plan, write, debug and review code. The product has a listing on the Claude marketplace at claude.com, where it is labeled an "Agentic Engineering Platform" and marked as powered by Claude. Its tagline on that listing reads: "Plan, write, debug, and review code across Kilo Desktop, VS Code, JetBrains, and the CLI."